**Q: I run investigations, not databases, and honestly I couldn't tell you how our claims are stored. I assume the fraud-detection skill in anthropics/healthcare just stops if I can't answer its technical questions?**

A: It doesn't stop. The skill's LOAD-CLAIMS guide tells Claude to "never dead-end", precisely because users often don't know the technical shape of their own claims data. Each "I don't know" is met with a next question that moves toward one of two things: a connection string or file path Claude can sample, or the name of the person who can supply one. Claude keeps going until about 100 rows are visible, which is when mapping can begin. The opening question is: "Where do your adjudicated claims live — a database I can connect to, files you can drop somewhere, or a system name?"